Choosing a directory layout for a Claude Code plugin skill depends on its complexity. Complex domains with validation utilities call for SKILL.md, `references/`, `examples/` and `scripts/`. Most plugin skills with detailed documentation fit SKILL.md plus `references/` and `examples/`, which is the recommended choice. Simple knowledge needing no complex resources can live in SKILL.md alone. The skill-development skill in Anthropic's plugin-dev toolkit names these the complete, standard and minimal skill.